`client.files().download()` is how the Java and Rust SDKs download a file that Claude's code execution tool created in the Files API, with parentheses after `files`. Other SDK languages spell the same operation differently. Python, TypeScript and Ruby use `client.files.download()`, which has no parentheses after `files`, while C# and Go capitalize both names in `client.Files.Download()`. All of them correspond to the REST endpoint `GET /v1/files/{file_id}/content`.